**New to this, sorry. What happens on the day my Claude API key hits its expiration? Does it get paused until I renew it?**

There's no renewal for a Developer API key. Once the expiration passes, requests made with the key return a 401 `authentication_error`. The expired key can't be turned back on; the only thing you can do with it is delete it. To call Claude again, create a new key in the Claude Console and put it wherever the old one was used.

You may get advance notice. Anthropic emails the person who created the key before it expires, provided the key lasts at least 3 days. The 3-hour and 1-day presets fall below that threshold, so track those deadlines yourself.